**Launch checklist: adding web search to a Claude API app that uses prompt caching**

Web search is a server tool on the Claude API, and it interacts with prompt caching in two separate ways. One is harmless and the other costs cache reuse.

**Before launch**

- [ ] *Decide whether search stays on for the whole conversation.* Flipping web search on or off between requests keeps the tools cache but invalidates the system cache and the messages cache. A per-message search switch in the interface would pay that price at every flip.
- [ ] *Review the settings that behave the same way.* A citations toggle, a change to `speed`, and an edit to the system prompt content each spare the tools cache and discard the two tiers after it.
- [ ] *Tell whoever watches the usage data to expect new writes.* When a request already uses caching, server tools such as web search add a 5-minute cache write after the tool results on their own. The write lands at a position where no `cache_control` marker was placed. It is intended behavior and does not signal a broken prefix.

**After launch**

- [ ] *Record writes by time-to-live (TTL), not just the total.* `cache_creation_input_tokens` is one number; `usage.cache_creation` splits it into `ephemeral_5m_input_tokens` and `ephemeral_1h_input_tokens`.

```python
# Python SDK response object
print(response.usage.cache_read_input_tokens)
print(response.usage.cache_creation)
```

- [ ] *Interpret the two signals separately.* Extra tokens under `ephemeral_5m_input_tokens` on turns that ran a search fit the automatic write. A collapse in `cache_read_input_tokens` right after search was toggled fits the loss of the system and messages tiers.